**Files the generator writes in anthropic-sdk-typescript**

`REVIEW.md`, the workflows under `.github/workflows`, and all of CLAUDE.md except "This repository's own rules" are written by the generator in anthropics/anthropic-sdk-typescript. The CLAUDE.md advises against editing such a workflow, because a change tends to conflict with the next codegen push. It also says not to commit `.stats.yml`, `scripts/mock-spec.json.gz` or any other file that only the generator writes, since they conflict with the next codegen push as well.